**I've always waited for Claude Code to finish before typing anything, because I assumed input was ignored while it worked. Is that right?**

That assumption stopped holding in spring 2025, in two steps. Claude Code 0.2.75, released on April 21, 2025, let you type a further message and hit Enter to queue it up while Claude was still working. Then version 0.2.108, released on May 13, 2025, let you send messages to Claude while it worked in order to steer it in real time.

So queuing additional messages came first, and real-time steering followed about three weeks later. If you notice Claude heading in the wrong direction mid-task, steering is the capability meant for correcting it without waiting for the work to end.